**We put an address in Bedrock base URL for Claude Desktop a while ago. Does Claude Code use it, and does it matter who operates that address?**

Yes to both. If **Bedrock base URL**, or the same field for another cloud provider, is filled in on the **Connection** page of the Enterprise Admin Console, Claude Code sends its model requests to that address while a developer is signed in to your organization. Whoever runs the address receives developers' prompts and also what signs each request. Before you turn on sign-in from Claude Code, open **Organization settings > Desktop 3P**, read the saved address, and confirm who operates it.